Choosing which session to list threads for happens in the URL path. In the beta Managed Agents API of the Claude API on Amazon Bedrock, a List Session Threads request carries the session's ID as a string in one path segment, and that segment is the `session_id` path parameter. No other path parameter exists on this endpoint. With the ID stored in a shell variable named `SESSION_ID`, the full URL looks like this:

```
https://bedrock.$AWS_REGION.amazonaws.com/anthropic/v1/sessions/$SESSION_ID/threads
```